In the terminal view of `ant beta:sessions connect` (ant CLI 1.32.0 or later), Enter sends what you typed to the Claude Managed Agents session as a `user.message` event. Alt+Enter or Ctrl+J starts a new line, so a message can span several lines before you send it. Esc interrupts the agent while it is running, using a `user.interrupt` event.